**Advisor tool (beta): HIPAA eligibility entry**

Anthropic marks the advisor tool "Not eligible" for HIPAA. The tool, in beta on Claude Platform, lets a faster executor model ask a higher-intelligence advisor model for strategic guidance partway through generation. Its data handling terms apply to `/v1/messages` when the `advisor` tool is present, so a Messages API request carrying that tool is outside HIPAA eligibility. Zero data retention is a separate status, and there the tool is eligible, with restrictions for Covered Models.